**My manager asked how many PRs and lines of code came out of Claude Code yesterday. Where do I find that?**

Request yesterday's UTC date from the Claude Code Analytics API and read the `core_metrics` object on each record:

```json
"core_metrics": {
  "num_sessions": 5,
  "lines_of_code": { "added": 1543, "removed": 892 },
  "commits_by_claude_code": 12,
  "pull_requests_by_claude_code": 2
}
```

`pull_requests_by_claude_code` counts pull requests opened with Claude Code's PR functionality, and `commits_by_claude_code` counts git commits made with its commit functionality. `lines_of_code.added` and `lines_of_code.removed` total the lines Claude Code added and removed over all files. `num_sessions` is how many distinct Claude Code sessions the actor (user or API key) started. Sum across records for an organization-wide figure.